The threat model in a Claude Security project records what Claude knows about your environment, and each finding's severity is rated against it. Your team can edit and correct it on the project's Resources tab, which also accepts documents such as architecture docs. Claude uses the threat model and those documents to decide what to flag and how to rate it. Claude Security is available in beta on Enterprise plans.